A product manager has a Claude-based ticket sorter that is right about seven times in ten, and he must decide whether feeding it similar past tickets deserves engineering time. That technique is retrieval-augmented generation (RAG): for each new ticket, the most similar labeled examples are fetched and added to the prompt.

The Claude Cookbook guide "Classification with Claude" measured the effect with Claude Haiku 5.5 (`claude-haiku-5-5`) on insurance support tickets in 10 categories. On a test set of 68 tickets, adding the 5 most similar training examples raised accuracy from about 70% to 94%, and most categories reached perfect or near-perfect accuracy. Errors did not disappear: recall was 0.67 for Billing Inquiries and 0.71 for General Inquiries, because some edge cases stayed ambiguous even with relevant examples. Those figures describe that one test set, so he should evaluate on his own tickets.